**Q: Is there one rule of thumb for the "best" agent architecture?**

Anthropic's "Building Effective AI Agents" guide offers one: the best architecture is the simplest one that meets today's requirements while providing a path to tomorrow's capabilities. The guide treats architecture as something that should evolve with a team's needs, and it gives three instructions for managing that evolution. Start simple, measure everything, and add complexity only when it delivers measurable value. The same guide explains the preference for simplicity by noting that simple systems are cheaper to run, easier to debug when things go wrong, and give clear metrics tied to business outcomes.